Every answer your application gives to Claude's running code has to be matched to the request that prompted it. With programmatic tool calling on the Claude API (code execution tool `code_execution_20260120` or later), the match is made by echoing the request's `toolu_...` ID in a `user` message:

```json
{
  "role": "user",
  "content": [
    {
      "type": "tool_result",
      "tool_use_id": "toolu_abc123",
      "content": "[{\"customer_id\": \"C1\", \"revenue\": 45000, \"orders\": 23}]"
    }
  ]
}
```

The script is handed the `content` value. The ID comes from the response's `tool_use` block, which also holds `name`, `input` and a `caller` typed with the code execution version.